Working with the Claude API from a terminal got a dedicated client on April 8, 2026. The tool was meant to speed up interaction with the API, and it integrated natively with Claude Code. It also let teams version their API resources by keeping them in YAML files. That command-line client, launched by Anthropic, is the `ant` CLI.